**Which setting do I edit? Self-hosted Claude Managed Agents, `vertex` provider, and the model postdates our server build.**

Edit `model_id_overrides`. That's where a self-hosted server gets a model newer than its release when `inference.provider` is `vertex`, meaning Claude Models on Google Cloud (Google managed). The same setting does the job under `foundry`, which is Microsoft Foundry. Add the model there, and if your account uses the model's Claude API ID, map that ID to itself. Then restart your servers.

Don't confuse it with `model_map`, which is the setting for the `gateway` provider, where calls go to a model gateway that you run. The `anthropic` and `bedrock` providers usually need no change, since the server finds the model in their model lists.